**Q: Can the patent license under the Claude for Legal CLA ever end? What if someone sues over my contribution?**

It can end for the party that sues. Section 3 of the Claude for Legal Individual Contributor License Agreement v2.2 covers an entity that institutes patent litigation against you or any other entity, alleging that your Contribution, or the Work you contributed to, constitutes direct or contributory patent infringement. A cross-claim or counterclaim in a lawsuit counts as such litigation. In that case, any patent licenses granted to that entity under the agreement for that Contribution or Work terminate as of the date the litigation is filed. "Work" here means the products owned or managed by Anthropic, PBC.